The `anthropic-workspace-id` header becomes mandatory on Claude API requests when a legacy workspace key is replaced by a personal or service account key scoped to the organization. It names the workspace to use, so deploying such a key means adding the header as well as changing the secret. The Python SDK can set it once per client:

```python
workspace_client = Anthropic(
    default_headers={"anthropic-workspace-id": "wrkspc_01AbCdEfGhJkLmNpQrStUvWx"},
)
```

Admin API requests refuse the header, so leave it out of those.